**To cut off one misbehaving customer, could I disable our EFS encryption key for a while?**

That would hit everyone on the key. In a platform's Enterprise Frontier Safeguards (EFS, in beta) project on Claude Models on Google Cloud (Google managed), all end customers share the bucket and key for each region. When either becomes unavailable, every end customer who uses it is affected, while nobody else is.

A key outage also acts quickly and broadly. Within about an hour, those customers' requests can be refused on any Claude model, including models that EFS doesn't cover, and this can continue until the key is working again.